The Web SDK Embedding guide in the Zoom plugin for Claude lists three embedding options for a Zoom web SDK. In the same-origin option, the SDK is loaded in the main page. With a same-origin iframe, the SDK runs in an iframe on the same domain. With a cross-origin iframe, the SDK runs in an iframe on a different domain.